**Decision guide: positive and negative numbers in the dcf-model skill**

Several inputs to a discounted cash flow model change meaning with their sign. The dcf-model skill, which instructs Claude within the model-builder plugin of Anthropic's financial-services repository, handles them as follows.

**Does the company have net debt or net cash?** Settle this during data validation, where the skill calls the check critical for valuation. The same checklist confirms diluted shares (watching for recent buybacks or issuances), tests historical margins against the business model, compares revenue growth with industry benchmarks and checks that the tax rate is reasonable, typically 21-28%.

The answer feeds the weighted average cost of capital (WACC):

```
Market Value Equity = Current Stock Price × Shares Outstanding
Net Debt = Total Debt - Cash & Equivalents
Enterprise Value = Market Cap + Net Debt

Equity Weight = Market Cap / Enterprise Value
Debt Weight = Net Debt / Enterprise Value

WACC = (Cost of Equity × Equity Weight) + (After-Tax Cost of Debt × Debt Weight)
```

- **If debt exceeds cash,** net debt is positive and the formulas apply directly.
- **If cash exceeds debt,** net debt is negative, the debt weight may be negative, and the WACC calculation adjusts accordingly.
- **If there is no debt,** WACC equals the cost of equity.

**Is working capital absorbing or releasing cash?** The skill calculates the change in net working capital as a percentage of the change in revenue, with a typical range of -2% to +2%.

- **If the number is negative,** it is a source of cash, called a working capital release.
- **If the number is positive,** it is a use of cash, called a working capital build.